Capacity to deliver is the fourth check in the go/no-go reference of the grant-rfp-writer skill, part of Anthropic's Small Business plugin. It asks whether the award, if won, can actually be delivered. The check looks at staff availability, cash flow through a reimbursement-based award, the reporting burden against admin capacity, and geographic reach. The reference holds that winning something the organization cannot deliver is worse than losing it, because the failure damages past performance, the asset that wins later work.